**Claude Fable 5.2 and the models ranked below it**

Claude Fable 5.2 is the frontier model, highest in cost and capability among the newest models in Anthropic's cost measurements. Below it, in descending order, are Claude Opus 5.5, Claude Sonnet 5.5 and Claude Haiku 5.5. When choosing or switching among them, compare cost per completed task rather than price per token. A model newer than these can raise or lower cost per task, so test an upgrade on your own tasks before switching.